**Pre-check for teams with custom sandbox images**

A team that runs its own sandbox image on Kubernetes risks losing all sessions on new pods if it enables copying of files in and out of sandboxes too early. In self-hosted Claude Managed Agents, where the Files API is in preview, an image from an earlier build leaves new sandbox pods unable to run a session of any kind. The safeguard is order: first rebuild all sandbox images, custom ones too, using the scripts and the `ant` version that the release's archive contains, and only then turn copying on.